A plain call to `GET /v1/organizations/workspaces/{workspace_id}/rate_limits` in the Claude API can look incomplete: groups that the workspace has not overridden are missing, and within a listed group only the overridden limiter types appear. That is the intended default of the beta List Workspace Rate Limits endpoint, which shows workspace-level overrides only. The setting behind it is the boolean query parameter `include_inherited`, which is `false` when the request leaves it out.